Starting an agent on `main` of `https://github.com/owner/repo` takes one object in the TypeScript SDK for Claude Managed Agents (beta):

```ts
{
  type: 'github_repository',
  url: 'https://github.com/owner/repo',
  authorization_token: process.env.GITHUB_TOKEN,
  checkout: { type: 'branch', name: 'main' },
}
```

Here the environment variable supplies the token used to clone the repo. That token should not be confused with GitHub MCP auth, since MCP tools use their own credential. The object goes in the `resources` array when the session is created.